**How to Connect and Check the Kemory Plugin**

The Kemory Plugin from the Claude marketplace gives Claude persistent memory across sessions, and it includes a component, named Kemory, that runs on your own computer. Three of the plugin's other parts deal with connecting Kemory and confirming that it works.

**Get connected.** After you install the plugin, the skill intended for getting Kemory connected is `kemory-setup`.

**Sign in.** The sign-in command is:

```
/login
```

It signs you in to Kemory in the browser. You do not have to install a CLI, and you do not have to paste an API key.

**Confirm that it works.** To find out whether Kemory is actually working, use:

```
/status
```

This check covers your credentials, whether the API is reachable, and the settings for capture and for context injection.

**Diagnose a fault.** The `kemory-setup` skill has a second job, which is diagnosis. It is meant for three situations in particular:

- The `kemory_*` tools, meaning the tools whose names begin with `kemory_`, are missing.
- The MCP server is unauthorised.
- Context injection is silent.

Context injection appears in both the check and the diagnosis. The `/status` command examines the context-injection settings, while `kemory-setup` diagnoses the case in which context injection has gone quiet. Both commands, `/login` and `/status`, and the `kemory-setup` skill ship as part of the Kemory Plugin.